OnChainDiligence verifies receipt proofs for autonomous-agent payments through `verify_receipt`, a read-only tool in its public MCP connector. Its Claude marketplace listing limits what a VALID result means: it proves receipt integrity and authenticity under the verifier contract only. A VALID result does not by itself prove safety, compliance, settlement, or service delivery.